**Is HIPAA support just for the Claude API, or can staff using Claude at work get it too?**

Anthropic offers HIPAA-ready options for both the Claude Platform, which developers use to build on the Claude API, and Claude Enterprise, the plan for giving employees access to Claude. On the Claude Platform, healthcare customers can sign a BAA (business associate agreement) with no Zero Data Retention requirement. On Claude Enterprise, a HIPAA-ready configuration is available with a BAA from Anthropic, and once it is enabled the organization can process Protected Health Information (PHI) through Claude in accordance with HIPAA.